The MCP connector is a beta feature of Claude Platform that links a Messages API request to remote servers speaking the Model Context Protocol (MCP). The connection is made directly from the Messages API, which means a developer has no separate MCP client to write. Once a request names a remote server, the tools of that server become accessible to Claude through the same API used for ordinary messages.